Nadia maintains two tools. One fetches email and forgets everything afterward. The other drives an agent that builds up a lot of working state before it needs the user's input. She worries that a redesign aimed at simple tools will abandon the second one.

The Model Context Protocol (MCP) proposal SEP-2322 (Multi Round-Trip Requests, created 2026-02-03) covers both. It optimizes for ephemeral tools, which accumulate no server-side state, and it continues to support persistent tools, which do accumulate state and generally already require a persistent storage layer. The workflows differ slightly, with the persistent one leveraging Tasks. Both use the same data structures, including `InputRequests` for the server's requests and `InputResponses` for the client's answers.

SEP-2322 has Final status and is preserved as a historical record, so Nadia should confirm the requirements in the current MCP specification.